# Four beliefs about tagged spend that don't hold

The Usage and Cost Analytics API's reports by project and project tag are in beta (header `analytics-usage-cost-2026-08-24`). They can include chat and session tags, which appear under `tags.claude_apps`.

**"Making a tag required removes the `null` rows."** Rows with no `tags.claude_apps` value remain normal under a required tag. All incognito chats fall into them, along with any other chat or session that had no value. Usage from apps where members can't set tags does as well, and so does usage that took place in a project but has no project recorded.

**"A tagged chat reports all of its cost under its tag."** Three exceptions exist. Usage in a project that had no value for the tag is `null`, even if the chat or session held a value before it moved there. Some usage arrives without the tag because the app didn't send it. A share of each claude.ai Research run's cost also has no value, whether or not the chat is tagged.

**"`anthropic:unknown` is the same as `null`."** A value with this prefix records that something was sent: a member's Claude app supplied a value outside the tag's set of values. To learn whom to ask for the right one, use the row's text as the filter and replace the tag grouping with `actor`.

**"A month is final once its rows sum correctly."** There is no fixed date after which a month stops changing. Rows that add up don't prove completeness, and neither does a `data_refreshed_at` timestamp later than the month's end.